An on-call engineer, Fatima, finds a log line that says only "400" from the nightly job that removes contractors from their groups. The job throws away the response body, so she cannot tell which problem occurred.

The detail she needs is inside that body. For the Claude API's Remove RBAC Group Member endpoint, which removes a User from an RBAC Group in Claude Enterprise organizations only, the endpoint's own error codes arrive as the value of `error.details.error_code`. Two of them, `rbac_group_grants_owner_access` and `rbac_group_owner_access_unconfirmed`, share HTTP status 400, so the status alone does not separate them. The third, `sandbox_egress_restricted`, comes with 403. Fatima changes the job to log the status together with `error.details.error_code`. She also keeps a fallback branch, since this endpoint, like any method, can also return the general HTTP errors of the Claude API.